# Mixing versus Preservation: Two Sides of Integration Quality

An integration across technologies can fall short in two ways: the systems may stay apart, or the correction may go too far. The scvi-tools skill's sysVI reference (bio-research plugin, anthropics/knowledge-work-plugins) has metrics and fixes for each side. "System" here means a technology, study or lab, and LISI is short for Local Inverse Simpson's Index.

| | Batch mixing | Biological conservation |
|---|---|---|
| Key metrics | ASW_batch, graph connectivity | NMI, ARI, ASW_label |
| LISI score | Batch LISI | Cell type LISI |
| Function | `lisi.ilisi_graph` | `lisi.clisi_graph` |
| Better direction | Higher means better mixing | Lower means better preservation |

Both LISI functions are imported from scib-metrics and read the same embedding, `X_integrated`. They differ in the annotation they take: the batch score uses `batch_key="system"`, and the cell type score uses `label_key="cell_type"`. The reference reports the mean of each.

```python
from scib_metrics import lisi

batch_lisi = lisi.ilisi_graph(adata, batch_key="system", use_rep="X_integrated")
ct_lisi = lisi.clisi_graph(adata, label_key="cell_type", use_rep="X_integrated")

print(f"Batch LISI: {batch_lisi.mean():.3f}")
print(f"Cell type LISI: {ct_lisi.mean():.3f}")
```

The troubleshooting table in the reference has an entry for each failure. Systems that don't mix are attributed to effects that are too strong, and the listed solution is to use more genes and increase `n_latent`, the number of latent dimensions. Over-correction is attributed to a model that is too aggressive, and the listed solution is to reduce `n_layers` or to use scANVI.